**Troubleshooting: computed Claude API cost looks wrong (Python)**

**Symptom:** Your code converts `usage` token counts from Claude API responses into dollars, and the totals seem off.

**Cause 1: advisor iterations are left out.** The API bills advisor iterations separately, at the rate of the advisor model. They show up in `usage.iterations` as entries with `type` set to `"advisor_message"`. Collect them, then price each one by its own `model` field and add the result to the total:

```python
advisor_entries = [
    it for it in getattr(usage, "iterations", None) or []
    if getattr(it, "type", None) == "advisor_message"
]
```

**Cause 2: prompt cache writes are counted as zero.** Cache-write tokens may be broken out by TTL (cache lifetime) under `usage.cache_creation`, but the breakdown is not always there. Code that reads only the split fields then misses the writes. Fall back to the aggregate field, which the Claude Cookbook cost optimization notebook bills as 5-minute writes:

```python
cc = getattr(usage, "cache_creation", None)
w5m = getattr(cc, "ephemeral_5m_input_tokens", 0) or 0
w1h = getattr(cc, "ephemeral_1h_input_tokens", 0) or 0
if not (w5m or w1h):
    w5m = usage.cache_creation_input_tokens or 0
```

**Cause 3: the price table is stale.** Figures copied from that notebook, such as $5 input and $25 output per million tokens for `claude-opus-5`, reflect list prices as of August 9, 2026. Per-token rates can change when new models ship or introductory pricing expires, and the notebook's 1.25 and 2.00 cache-write multipliers belong to the same snapshot. Check both against current prices.